Dreams, a research preview feature of Claude Managed Agents on the Claude API, clean up the memory stores that agents write to as they work. A dream reads an existing memory store together with transcripts of past sessions and produces a new, reorganized store. In that new store, duplicates are merged, entries that are stale or contradicted are replaced with the latest value, and new insights are surfaced. The cleanup is needed because an agent's individual writes are local and incremental.